The `anthropic` crate, which is the Anthropic Rust SDK for the Claude API, comes with two conditions worth knowing up front. It requires Rust 1.94.1 or later, so an older toolchain falls outside its requirements. It is also in beta: until the SDK reaches version 1.0, a minor release can include breaking changes. Code written against one pre-1.0 minor version may therefore need edits after moving to the next.